`client.Files.Upload()` sends a file from disk to the Claude API when given an opened file in `anthropic.FileUploadParams`. In the Anthropic Go SDK, the steps are to open the file, check the error, defer the close and call the method. The metadata that comes back carries the file's `ID`.

```go
file, err := os.Open("/path/to/file.json")
if err != nil {
	panic(err)
}
defer file.Close()

fileMetadata, err := client.Files.Upload(context.TODO(), anthropic.FileUploadParams{
	File: anthropic.File(file, "custom-name.json", "application/json"),
})
if err != nil {
	panic(err)
}
fmt.Println(fileMetadata.ID)
```

If the `anthropic.File()` wrapper were left out, the name sent would be `file.json`, the part of the path after the last `/`.